`#!/usr/bin/env dotnet` is a shebang line from .NET file-based-app syntax, and `#:package Anthropic@*` is a directive from the same syntax. Neither one belongs in a `Program.cs` that calls the Claude API through the Anthropic C# SDK and is compiled through an existing `.csproj`. In that case each line fails with `CS1024: Preprocessor directive expected`. The file should instead be a plain body: `using` statements first, then top-level statements.

```csharp
using System;
using Anthropic;
using Anthropic.Models.Messages;

AnthropicClient client = new();
```